It is a new year, and Hank, a self-employed electrician, asks Claude for his quarterly estimated payment for 2026. He assumes the rates behind it are current.

The tax-season-organizer skill in Anthropic's small-business plugin keeps its brackets, wage base and due dates in `reference/calculation-assumptions.md`, and those are 2025 figures. The skill tells Claude to name the tax year in every output. When the year being prepared is not 2025, as in Hank's case, Claude is to say so loudly before showing any number. It then cites current figures from IRS.gov or asks the owner for them.

The skill's rule on gaps is direct: "Never invent a bracket, a wage base, or a due date."